**Choosing a lever in eval hill-climbing**

Hill-climbing means changing a Claude-powered app, rerunning a fixed eval and keeping what improves the score. A lever is any part of the app that a round can change. Prompt wording is only one lever, and tool descriptions and API parameters are others. Early in the loop especially, spending a round on an entirely different lever can be worth more than a further variation of the same sentence, because it reveals where the headroom lies.

Levers are compared by effect, and the length of the resulting diff says nothing about it.

| Candidate change | Diff size | Can it be the whole fix? |
|---|---|---|
| Add one missing fact | Tiny | Yes |
| Use a different `effort` setting | Tiny | Yes |
| Add a new tool | Larger | Yes |

The bar that a candidate must pass is visibility. Every eval has a noise floor, the range within which its score moves by chance, and a change with a smaller effect than that is kept or reverted more or less at random. A round should go only to a change the eval can see. A fix that the user named explicitly is exempt: it gets its round regardless, with a note in the status message if it is expected to fall within the noise.

Sometimes no single failure behavior loses enough score to clear the floor. The loop has then stalled, and the right response is to categorize the failures without inflating the change. The floor comes down when reps (repeated runs per case) or cases are added, so that round's status message should offer the user more of them.